About 20 transcripts at a time is the pace set for a memory distillation example on Claude Managed Agents, in which an agent distills transcript files into a memory directory. The agent completes one group fully before it moves to the following one. All of the groups belong to a single workflow run, and the agent is asked to report back, in the prompt's words, "tell me what happened." These instructions come from the memory_distill `work_request.md` prompt in Anthropic's claude-cookbooks GitHub repository.